Letting an Anthropic SDK trade Google identity tokens for Claude API access tokens, and keep them refreshed, takes one Workload Identity Federation option. If that option takes a token provider, pass one that fetches a new identity token from the Google Cloud metadata server. The name varies by language:

- PHP: `identityProvider`
- Rust: `.identity_token()`
- C#: `IdentityTokenProvider`
- Java: `IdentityTokenConfig`
- Go: `option.WithFederationTokenProvider()`
- TypeScript: `identityTokenProvider`
- Python: `identity_token_provider`